**Q: Our alert feed is noisy. With claude-tag-oncall, Claude will just clear the flapping and stale alerts for us, right?**

It won't. The `incident-investigate` skill flags flapping and stale alerts once, but Claude never acks or clears them. The skill acts as the standing sorting layer for a team's alert feed, applying a signal-vs-noise ladder: repeats, twins and storms are folded into one thread, flapping and stale alerts get their single flag, and chatter is silenced.

Two other pieces address the noise. The skill drafts fixes for bad alert rules, and there is an optional scheduled review of alerts that nobody replied to.